**A teammate says Anthropic's SDK has a "dangerous" flag for front-end code. What is it called, and where does it go?**

The option is `dangerouslyAllowBrowser`, and it goes in the SDK instantiation, meaning the settings you pass when you create the client:

```
dangerouslyAllowBrowser: true
```

Setting it to `true` enables use of the SDK in browsers. Anthropic added this support on August 22, 2024, by returning CORS headers in Claude API responses. CORS (cross-origin resource sharing) headers are what allow a web page to read a response from another domain. The change had two parts: the API began sending those headers, and the developer turns the feature on with the option above.